**The cell types scANVI assigned to my sample are plainly incorrect. My atlas came from a different tissue than my sample. Is that likely the culprit?**

Yes, that matches the guidance in Anthropic's bio-research plugin. In the scvi-tools skill, the label transfer reference (`label_transfer.md`) lists wrong predictions as a known issue in scANVI reference mapping and gives the cause as a reference that doesn't match the tissue. Reference mapping predicts cell types in unannotated query data with a model trained on an annotated reference dataset, such as your atlas. The recommended solution is to use a tissue-appropriate reference, so replace the atlas with one suited to the tissue your query sample came from.